A site reliability engineer is reading through a demo before running it and wants to trace how a job gets from Anthropic to her server, and which secret travels where.

The OpenShell quickstart for Claude Managed Agents uses a chain of three parts. First, `start.sh` runs `ant beta:worker poll` on the host, using the environment key, against a self-hosted environment. That environment is a work queue from which her machines claim sessions. Second, `on-work.sh` runs once per work item. Third, `on-work.sh` hands the session token, on stdin, to `ant beta:worker run`, the worker that runs inside that session's NVIDIA OpenShell sandbox and carries out the agent's bash and file operations.

The two credentials therefore have separate jobs. The environment key stays with the poller on the host and never enters a sandbox, while each worker receives only its own session's token over stdin.